**Q: Async browser toolset driver in Python: which base class, and where do the imports come from?**

For `AsyncAnthropic`, subclass `BetaAsyncAbstractBrowserToolset20260801` instead of the synchronous `BetaAbstractBrowserToolset20260801`. In the async class, the members (tools such as `navigate` and `screenshot`), `_browser_state` and `close` are all `async def`.

The Anthropic Python SDK splits the imports across three modules:

- `anthropic.tools.browser` holds the driver classes and results, such as `BetaBrowserNavigateResult`, `BetaScreenshotResult`, `BetaBrowserState` and `BetaToolsetCallContext`.
- `anthropic.tools` holds the errors, such as `ToolError`.
- `anthropic.types.beta` holds the generated inputs, blocks and `*Param` types, such as `BetaBrowserNavigateInput` and `BetaToolResultBlockParam`.

```py
from anthropic.tools.browser import BetaAsyncAbstractBrowserToolset20260801, BetaBrowserState
from anthropic.tools import ToolError
from anthropic.types.beta import BetaBrowserNavigateInput
```